The words that appear in a reply from Claude are not what the underlying language model directly produces. It produces numbers, each identifying a chunk of text, and those numbers are then turned back into readable writing. That step is called decoding, and the numbers are token IDs. The prompt takes the opposite path, since it is converted from text into token IDs before processing.